A former physiotherapist has an idea for a small software company and has started using Claude to think it through. She wants one guide that follows a young company from first idea to growth, with things she can actually try rather than general encouragement.

Anthropic published such a guide on May 14, 2026, under the title "The founder's playbook: Building an AI-native startup." It is a practical playbook about how founders are using AI at every stage of the startup journey. Its contents include practical exercises, frameworks, and prompts for using Claude, which suits someone who wants concrete steps to follow. The article that introduces it appears on claude.com, links to the playbook itself, and lists Claude Cowork, Claude Platform, Claude Code, and the Claude apps as the products concerned.